Sales reps at a bicycle-parts wholesaler ask their assistant, "What should this shop reorder?" The answer is two sentences long, yet it arrives slowly and the token count is far higher than the reply suggests. The logs show Claude reading the shop's profile, looking up its orders and then checking inventory.

This is how standard tool use works on the Claude API. Each tool call is a round trip: Claude calls the tool, the result lands in Claude's context, Claude reasons about it, and only then calls the next tool. Three sequential actions make three round trips. Each adds latency and tokens, even though most of the intermediate data is never needed again.

Programmatic tool calling is the alternative for such chains. Claude composes the calls into a script, and only the script's final output returns to Claude.